Priya has inherited a TypeScript service built on the Claude Agent SDK (`@anthropic-ai/claude-agent-sdk`). Some of its event handlers return a tiny object with a flag, others return decisions and messages, and she cannot tell whether both styles are legitimate.

Both are. The handlers are hooks, and a hook's return value has the type `HookJSONOutput`, a union of two shapes:

```typescript
type HookJSONOutput = AsyncHookJSONOutput | SyncHookJSONOutput;

type AsyncHookJSONOutput = {
  async: true;
  asyncTimeout?: number;
};
```

The asynchronous shape requires `async: true` and has one optional field, the number `asyncTimeout`. It defines nothing else. Fields such as `decision`, `reason`, `systemMessage` and `hookSpecificOutput` belong to `SyncHookJSONOutput`. When Priya needs a handler to hand back a decision or event-specific data, she writes the synchronous shape, and she leaves the `{ async: true }` returns in place as valid output.